The Admin API sign_out endpoint for Claude Enterprise, `POST /v1/organizations/users/{user_id}/sign_out`, comes with two example situations in Anthropic's Claude changelog of Nov 5, 2026: a laptop goes missing, or an account looks wrong. In either case the beta call ends the member's sign-in sessions and trusted devices on every browser and device.